Anthropic has no control over which tools plugin developers make available, and it is unable to verify that such tools will work as intended or stay unchanged. For that reason, users are advised to use plugins only when they come from developers they trust. This caution is printed on the Claude marketplace page of the MCP server plugin Informatica Catalog Discovery.